A regional sales director, Ravi, has two minutes before he joins a customer meeting as executive sponsor. He asks which part of the rep's plan gives him the situation fastest.

In the template of the `generate-account-plan` command, part of the partner-built Common Room plugin in Anthropic's `anthropics/knowledge-work-plugins` repository, the first two sections do that. The Executive Summary is 3-4 sentences covering relationship status, key opportunity, primary risk and recommended priority. The Account Overview follows as a table:

```
| Field | Value |
|---|---|
| Industry | ... |
| Size | ... |
| Domain | ... |
| CRM Owner | ... |
| Opp Stage | ... |
| ARR | ... |
| Scores | ... |
```

Opp Stage is the opportunity stage, and ARR is annual recurring revenue. Ravi can read the summary for the recommended priority and scan the seven fields for the account's basic facts.